If Claude asks to create a file on one turn and to view it on the next, the file exists only because the developer's application wrote it and kept it. The Claude API is stateless, so the same holds for a shell session that spans several turns. This follows from the bash and text editor tools being client-executed: Claude's part is to emit a `tool_use` block, while performing the action locally and sending the outcome back as a `tool_result` fall to the developer's code.